When a financial model template specifically calls for numbers taken from a company's 10-K or 10-Q, the model-builder agent plugin in Anthropic's anthropics/financial-services repository has a guide for the job. If the template already supplies its data or draws on some other data source, that guide is not needed. It lives at `plugins/agent-plugins/model-builder/skills/3-statement-model/references/sec-filings.md`, as part of the 3-statement-model skill, and is titled SEC Filings Data Extraction Reference.